Logs from a patent-research assistant show zero calls to the stronger model that its developer attached for hard questions. The setup uses Claude Platform's advisor tool, which lets the executor (the model doing the task) consult a second model, and the prompt never mentions consulting.

Anthropic saw the same thing on GPQA Diamond, a 198-question graduate-level set, on October 7, 2026. A Claude Opus 5.5 advisor was added with no prompt asking for consultations. Neither Claude Haiku 5.5 nor Claude Sonnet 5.5, acting as executor at default effort, called it on any question. The pairings scored 0.5 points (Claude Haiku 5.5) and 1.0 points (Claude Sonnet 5.5) above the executor alone, both within run-to-run noise across two runs per configuration.

Attaching the tool was not enough in that test. The developer can try a prompt that asks for consultations, then recheck the call count and scores.